The `fto-triage` skill in Anthropic's ip-legal plugin warns that the US claim chart, with its all-elements rule, doctrine of equivalents (DOE), prosecution history estoppel and §284/§289 damages, does not transfer to other patent systems. For Germany it lists utility models (Gebrauchsmuster), the Schneidmesser/Kunststoffrohrteil questions for DOE, and bifurcated validity and infringement proceedings. China has utility models (shiyong xinxing), CNIPA examination and different claim construction. Japan has utility models, JPO examination and a narrower DOE. For Europe, the freedom-to-operate skill notes unified patent court (UPC) procedure as of 2023.